Leave `status: "running"` off a `tool_result` block and the Claude Messages API considers that tool call over. Include it and the call stays open for a later result. Exactly one value keeps a call alive, so an application that intends to report a build's outcome later has to set it on the block it sends now. Async tools, available on select models including Claude Opus 5.6, name the open kind a running result and every other kind a final result.